**Extraction broke partway. I'm following the Docker Compose upgrade for self-hosted Claude Managed Agents, and the `tar` step failed. Can I rerun `tar` alone and carry on from there?**

Rerun the whole set. After a `tar` failure, fix whatever caused it and then run all the commands that prepare the new release again, in the same terminal you used before.

Save your work before retrying. The preparation commands overwrite the new `.env` and the new `compose.config.yaml` on every run, so any edits you have made to those two files need to be saved first.

This full rerun is specific to `tar`. A failure in `keep-names.sh` or `cp` is handled differently: you rerun only those two commands from the old Compose directory and leave the archive alone.